**Briefing for a statistician auditing a hillclimb eval**

You have been given a `state.json` in hillclimb state schema v2, the file an adapter passes to the `report.html` renderer, and asked whether its variant comparisons hold up.

**Raw observations.** The smallest unit is the `RepResult`: one repetition (rep) of one variant on one test case. Measurements are in `scores`, a map from metric id to number and the only field of the type with no optional marker. Some reps carry no measurements. A rep that did not finish `'ok'` has a `status` string such as `'truncated'` and `scores` equal to `{}`. Successful reps have no `status` key at all.

**The comparison statistic.** A variant is compared with its reference through a `PairedDelta`, whose five fields are the numbers `mean`, `ci_lo`, `ci_hi` and `n` plus the boolean `significant`. The sampling unit is the case rather than the rep:

1. Keep the cases that exist in both variants. Their count is `n`.
2. For each one, compute the variant's mean across reps minus the reference's mean across reps.
3. Average those differences to get `mean`, and take a Wald confidence interval over them for `ci_lo` and `ci_hi`.
4. Set `significant` when zero lies outside that interval.

**An apparent contradiction to expect.** The file may also contain `SplitScore` objects, each an unpaired score with an optional interval. Overlap between two of those intervals does not refute a significant `PairedDelta`. Differencing within cases cancels the variance between cases, which makes the paired test the more powerful of the two, so a clearly non-zero delta can coexist with overlapping unpaired intervals.